**Questions and answers on the Zoom Probe SDK**

The answers reflect the probe-sdk skill in the Zoom plugin, a partner-built Claude plugin found in the anthropics/knowledge-work-plugins GitHub repository.

**When is the Probe SDK used, and for what?**
It is used before real-time media starts. According to the skill, it settles a single question, whether this user, device and network can support an acceptable experience.

**In what order does an app work with it?**
The skill lists five steps: (1) initialize, (2) permissions and devices, (3) targeted diagnostics, (4) comprehensive diagnostics, (5) tear-down and cleanup.

**Which calls come before any diagnostics run?**
After initialization, step 2 has two calls. `requestMediaDevicePermission({ audio: true, video: true })` asks for audio and video permission, and `requestMediaDevices()` requests the devices.

**What does an app call when the check is over?**
Step 5 lists `stopToDiagnose()` or `stopToDiagnoseVideo(stream?)` for stopping, `releaseMediaStream(stream)` for the media stream, and `cleanup()`.

**Is there one standard definition of an acceptable experience?**
The skill advises that the readiness policy, meaning the thresholds applied to diagnostic results, stay product-specific. It should also be versioned, and the skill's example is `policy_version=2026-02`. Within the policy, each output signal gets explicit `allow`, `warn` and `block` thresholds for network, audio and video outcomes.